**Additive permissions in Claude Enterprise custom roles**

Additive permissions means that the grants from a member's Claude Enterprise custom roles add together. Because of this, combining a base role with additive roles composes cleanly and without conflicts. A member covered by a "Standard Access" role with web search, memory, and projects, plus a "Cowork Enabled" role that only adds Cowork, is granted all four. Each feature must still be enabled at the organization level.